**`order` on List Sessions**

`order` sets the sort direction for List Sessions, the Claude API endpoint `GET /v1/sessions` in the Managed Agents beta. Results are ordered by `created_at`, and the optional parameter takes either `asc` or `desc`. When it is left out, the direction defaults to `desc`, which puts the newest sessions first.

```bash
curl "https://api.anthropic.com/v1/sessions?order=asc" \
    -H 'anthropic-version: 2026-10-21' \
    -H 'anthropic-beta: managed-agents-2026-04-01' \
    -H "Authorization: Bearer $ANTHROPIC_API_KEY"
```